**How the Code Modernization plugin supports shared work**

Code Modernization is a Claude Code plugin, published as `code-modernization` in Anthropic's `claude-plugins-official` marketplace, that takes a legacy codebase through analysis, planning, rebuilding and proof. It keeps its state in files, not in chat. Later commands read the brief, the intent and `PREFLIGHT.md` instead of the conversation. A second person, or the same person in a fresh session, can therefore run the status command and continue:

```
/code-modernization:modernize-status <name>
```

Here `<name>` is the short label chosen for the system.

Sharing those files through version control is the team's job. The plugin's commands never commit to the user's repository, so users commit the `analysis/` and `modernized/` folders themselves. An uplift, which is one of the plugin's ways of building, gives its working copy a local history of its own so that there is a reviewable diff.

The first artifacts each have a reviewer suggested by the plugin's README. `PREFLIGHT.md` holds the five preflight answers, the scope boundary and the build checks, and it goes to whoever owns the build. `ASSESSMENT.md` and `REPORT.html` go to the engineering lead or sponsor. Engineers who know the system review `topology.json` and `TOPOLOGY.html`.

Continuing from files differs from resuming an interrupted job. On Claude Code builds that have the Workflow tool, large runs are resumable: a stopped run picks up in the same session using its run ID, and agents that had already finished replay from the journal. The `extract-rules` step shards its work by module and asks before it starts a big run.